Kwame has stewarded one Model Context Protocol (MCP) tool for a good while. His interests now span the whole protocol, and he asks a friend how to apply for a say in technical direction across every repository.

The role he describes is Core Maintainer on the MCP Contributor Ladder. A Core Maintainer provides project-wide technical leadership and has administrative rights on all repositories, whereas a Maintainer has merge rights in an owned area. The authority of the role is defined in MCP's Governance document.

The role is by invitation, after sustained contribution as a Maintainer. Where Member has a minimum of 2-3 months and Maintainer a minimum of 6 months as a Member, no month count is given for Core Maintainer. Kwame's path is to continue his work as a Maintainer.